Counting rows in a day of Claude Code usage results can overstate how many people and API keys were active. One user or API key, called an actor, gets a separate record for every distinct mix of terminal, customer type, subscription type and remote or local use. In the Claude Code Analytics API, those dimensions are named `terminal_type`, `customer_type`, `subscription_type` and `is_remote`, and the behavior is called actor-level data.